**Q: My change to anthropic-sdk-rust leaves every signature alone, but it changes what happens at runtime. My understanding is that this can still count as breaking. Correct?**

Correct. The repository's CLAUDE.md says "Runtime behavior is the contract." A runtime change that users could depend on is breaking even when no signature changes and no check sees it. Two related rules apply to new features. When a new feature is switched off, nothing may change: the requests, the responses and the errors have to be the same as they were before the feature existed. And any new implicit behavior has to ship with a way to turn it off.